**Do I need a separate moderation tool for my Claude API app, or can Claude do that job itself?**

Claude can do it. Using Claude for your content moderation is one of the advanced safeguards that Anthropic suggests for API deployments, and Anthropic's developer docs have guidance on content moderation.

The other advanced safeguard is to run a moderation API against all end-user prompts before they reach Claude. At the comprehensive tier, prompts that Claude marks as harmful while acting as a moderator can feed an internal human review system, so that your team can restrict or remove users with high violation rates.